App Attest support on the Claude Platform widened on January 5, 2027: iOS and macOS apps that use App Attest can now call Claude Opus 5.6 and Claude Fable models. Both Claude Opus 5.6 and the Claude Fable models come with a 30-day data retention requirement. If an App Attest app calls one of these models, its developer should check the app's App Store privacy details.